# Four Mistaken Beliefs About Prompt Caching on the Claude Messages API

Prompt caching lets repeated requests to the Claude Messages API reuse a stable prefix, meaning the opening part of a prompt that stays identical between calls. Each belief below is followed by a correction for raw HTTP callers.

**"Caching needs its own URL or header."** Anthropic's cURL caching example posts to `https://api.anthropic.com/v1/messages` and sends only `Content-Type: application/json`, `x-api-key: $ANTHROPIC_API_KEY` and `anthropic-version: 2026-10-21`. The tool-use example sends that same trio. The body switches each feature on, through `cache_control` for caching and `tools` for tool use.

**"The block-level marker wraps the content it caches."** The marker lives inside the content block, as a sibling of `type` and `text`. Its key is `cache_control` and its value is `{"type": "ephemeral"}`. It belongs on the last block of the stable prefix.

```json
{"type": "text", "text": "<large shared prompt...>", "cache_control": {"type": "ephemeral"}}
```

**"A one-hour entry uses a different `type`."** The `type` remains `"ephemeral"`. A second key, `ttl` (time to live), is added with the string value `"1h"`:

```json
"cache_control": {"type": "ephemeral", "ttl": "1h"}
```

**"Someone always has to pick the block."** Picking is optional. When `"cache_control"` appears as a top-level field of the request body, alongside `model` and `messages`, the API places the marker by itself on the last cacheable block:

```json
{
  "model": "claude-opus-5-6",
  "max_tokens": 16000,
  "cache_control": {"type": "ephemeral"},
  "system": [{"type": "text", "text": "<large shared prompt...>"}],
  "messages": [{"role": "user", "content": "Summarize the key points"}]
}
```